While reviewing a colleague's conversion code for a Windows tutoring app that sends drawn diagrams into Zoom, Lucas notices that color is calculated for only some pixels while brightness is calculated for all of them. He wonders whether that is a bug.

It matches the `RGBToYUV420` function in the Zoom plugin's Send Raw Video example (anthropics/knowledge-work-plugins). In YUV420 (I420) the U and V color planes are each a quarter the size of the Y brightness plane. The function therefore writes Y for every pixel but computes U and V at quarter resolution, only where both `x` and `y` are even, and stores them at `(y / 2) * (width / 2) + (x / 2)`:

```cpp
yBuffer[y * width + x] = (char)Y;

if (y % 2 == 0 && x % 2 == 0) {
    int uvIndex = (y / 2) * (width / 2) + (x / 2);
    int U = ((-38 * R - 74 * G + 112 * B + 128) >> 8) + 128;
    int V = ((112 * R - 94 * G - 18 * B + 128) >> 8) + 128;

    uBuffer[uvIndex] = (char)U;
    vBuffer[uvIndex] = (char)V;
}
```